**Q: I'm using the Zoom plugin for Claude and need to work out which OAuth scope a given Zoom Phone API call needs. Does the plugin have a lookup for that?**

It does. The Zoom plugin lives under `partner-built/zoom-plugin` in Anthropic's `knowledge-work-plugins` GitHub repository, and it includes an OAuth reference file at `skills/oauth/references/granular-scopes.md`. That file is a set of tables, each pairing a Zoom API endpoint with the granular OAuth scopes listed for it. It credits Zoom's developer documentation at `https://developers.zoom.us/docs/integrations/oauth-scopes-granular/` as where the information comes from.

Among the Zoom Phone tables are a Sites group, covering phone sites, their settings and their outbound caller ID numbers, and a Users group, covering profiles, calling plans, user policy, batch operations and similar calls.